Lucas, a QA engineer at a travel booking startup, is checking an agent built on Anthropic's beta Managed Agents API. The team left some tool settings unspecified, and he wants to know what values the tools ended up with. The type that describes this is `BetaManagedAgentsAgentToolsetDefaultConfig`, the resolved default configuration for agent tools.

It has two fields. `enabled` is a boolean. `permission_policy` is the permission policy for tool execution, and it is one of `BetaManagedAgentsAlwaysAllowPolicy`, `BetaManagedAgentsAlwaysAskPolicy` or `BetaManagedAgentsAutoPolicy`.

Neither field is marked optional or nullable in this resolved type. That differs from the related `BetaManagedAgentsAgentToolsetDefaultConfigParams`, where both `enabled` and `permission_policy` are optional and may be null. Lucas reads the resolved object to see the actual defaults.